A subagent's model and effort setting on the Claude API need not match the main agent's. A subagent is a separate request that handles one subtask in its own context, and its model and effort are their own choice, to be matched to that subtask. Judge the choice by the seconds, quality and cost of the whole task, and not by the subagent's numbers alone.